# Images returned by MCP tools in Claude Code

An MCP (Model Context Protocol) tool can answer a call with a picture. When the picture is a PNG, JPEG, GIF, or WebP image, Claude Code places it inline in the conversation, where Claude sees it. That inline copy is not guaranteed to match the original: it may be scaled down or compressed so that it fits the model's image size limits.

For this reason it helps to know about the second copy. In Claude Code v2.1.283 or later, the original bytes are also saved to a file in the session's `tool-results` directory under `~/.claude/projects/`, and Claude is given the path. With that path Claude can crop, convert, or reuse the full-resolution file using tools such as Bash.

The saved file depends on session persistence. Disabling persistence with the `--no-session-persistence` flag or with `CLAUDE_CODE_SKIP_PROMPT_HISTORY` means Claude Code writes no image file, and the inline copy is all that Claude receives.

Size limits also treat images differently from text. A server author can declare the `anthropic/maxResultSizeChars` annotation on a tool to set that tool's result size, and for text content the annotation works regardless of the `MAX_MCP_OUTPUT_TOKENS` environment variable, sparing users from raising it. Image data gets no such exemption: tools that return it stay under the token limit. A user changes that limit in the shell before starting Claude Code:

```bash
export MAX_MCP_OUTPUT_TOKENS=50000
claude
```